`claude_code_github_analytics_enabled` is the update type for a change to an organization's Claude Code GitHub analytics setting, and `claude_code_metrics_logging_enabled` is the update type for a change to its Claude Code metrics logging setting. The Claude Compliance API places both in the `updates` array of a `ClaudeOrganizationSettingsUpdated` activity returned by `GET /v1/compliance/activities`. Each one has optional `current_value` and `previous_value` fields that take a boolean or null.

```json
{
  "type": "claude_code_github_analytics_enabled",
  "current_value": false,
  "previous_value": true
}
```